**Interrupted the session, but the run still says running**

*Chasing an oddity in Claude Managed Agents (beta): I interrupted, then listed events, and the latest status for my dynamic workflow run is `workflow_run.status_running`. Did the interrupt fail?*

Not necessarily. For an open run, the newest status event, `workflow_run.status_running` or `workflow_run.status_idle`, says whether the run is running or idle, provided the run has a status event at all. The signal has two limits. A run paused after an interrupt might still show as running, which may be what you're seeing. Also, `status_running` doesn't mean that any of the run's threads is doing work at that moment.

Either way, the run remains open until its `workflow_run.status_ended` arrives.